**I'm annotating a list of API routes with their data-handling status. Which ones does the Managed Agents status cover?**

Three endpoints carry the Claude Managed Agents data-handling status:

- `/v1/agents`
- `/v1/sessions`
- `/v1/environments`

For each, the status has two parts. They are not eligible for HIPAA, which holds for all Managed Agents sub-features, including memory stores (the beta feature for agent memory that survives across sessions). They are also not eligible for zero data retention (ZDR), except for self-hosted Managed Agents under Legacy ZDR. One more detail belongs next to `/v1/sessions` in your notes: sessions are stateful resources, and their transcripts persist until you delete them.